**I need a list of our Purview sensitivity label GUIDs for the Claude for Office add-in. I'd rather not register an app in Azure just for that. Can PowerShell do it without one?**

It can. The Purview compliance PowerShell module uses Microsoft's first-party sign-in, so no app registration is needed. Run `Install-Module ExchangeOnlineManagement` one time, then connect as an admin and print the label taxonomy:

```powershell
# One-time: Install-Module ExchangeOnlineManagement
Connect-IPPSSession -UserPrincipalName admin@theirtenant.com
Get-Label | Sort-Object Priority | Format-Table Priority, DisplayName, Name, Guid, ParentId
```

Substitute your own admin account for the placeholder address. The resulting table gives you the GUIDs that the add-in's `access_policies` allow/deny statements match, and you pull it once.